Two MCP servers both called `github` can get opposite results from the same Claude Code allowlist. The one reached over HTTP loads, while the stdio one running the unlisted command `["node", "server.js"]` doesn't. A listed command makes names irrelevant for stdio servers, but HTTP servers still match by name when no URL entry is present. This outcome comes from an `allowedMcpServers` list that pairs a name with a command:

```json
[
  { "serverName": "github" },
  { "serverCommand": ["npx", "-y", "@modelcontextprotocol/server-filesystem", "."] }
]
```